Which control was attested, with what value, until when, and what the value was beforehand are all preserved verbatim in an Open Cybersecurity Schema Framework (OCSF) 1.6.0 event. They sit in `entity.uid` (from `control`), `entity.data.status` (from `status`), `entity.data.review_date` (from `review_date`) and `unmapped.previous_status` (from `previous_status`). Two constants label the entity: `Security control attestation` in `entity.type` and `99` (Other) in `entity.type_id`. This layout applies to the Anthropic Compliance API Security posture activity `org_security_control_attestation_updated`.